# Design note: an unattended overnight pipeline on Claude Fable 5

**Setting.** An agent works on a repository each night with nobody watching. The harness is the application code that runs it and assembles its prompts.

**Decision 1: hide the token countdown.** Showing remaining tokens is the most frequent trigger for a rare Claude Fable 5 behavior in very long sessions, where it suggests a fresh session, offers a summary and handoff, or cuts back its own work. The harness leaves those counts out. Should they become unavoidable, it will add: "You have ample context remaining. Do not stop, summarize, or suggest a new session on account of context limits. Continue the work."

**Decision 2: declare autonomy in a system reminder.** To prevent early stopping, the reminder says the user is absent and cannot reply mid-task, and that reversible actions following from the original request need no permission. It continues:

```text
Before ending your turn, check your last paragraph. If it is a plan, an analysis, a question, a list of next steps, or a promise about work you have not done ("I'll…", "let me know when…"), do that work now with tool calls. End your turn only when the task is complete or you are blocked on input only the user can provide.
```

**Decision 3: carry lessons between nights.** Recording lessons and referring back to them is something Claude Fable 5 benefits from particularly, and plain Markdown suffices for storage. The agent is told to keep each lesson in its own file headed by a one-line summary, and to log both corrections and confirmed approaches with the reason they mattered. It omits anything already in the repository or chat history, edits an existing note instead of duplicating it, and deletes notes found to be wrong.